**Keeping an Agent SDK session open for more messages**

An application built on the Claude Agent SDK sometimes needs to keep talking to an agent that is already running: it has follow-up messages to deliver, a picture to include with one of them, or a response it wants to cut short so that Claude can be redirected. All three needs are met by one feature, which holds a single session open for multiple messages. That feature is named streaming input.